The `cease-desist` skill in the ip-legal plugin of Anthropic's claude-for-legal repository has a drafting rule titled "No overbroad assertions." If a mark is registered in one class and the accused use falls in a different class, the cease-and-desist letter (C&D) should say so and should not pretend that the registration covers both. The skill's stated reason is that overbroad C&Ds are evidence of bad faith and can support §43(a)(1)(B) or Rule 11 exposure.